**Q: Our Claude for Government sign-in rules include one listed as "Anyone with IdP group." I'm tidying up. Is it harmless to remove it or drag it down?**

It may not be. **Anyone with IdP group** is how Claude for Government lists an identity provider group rule among the sign-in rules. Removing that rule, or moving it lower in the list, can move people who are already in its organization at their next sign-in. Sign-in rules run on every sign-in and the first match from the top wins, so a rule pointing elsewhere may catch them instead.

A move ends the person's active sessions and takes away their seat and role in the organization they leave.